**Waiting for a 403 that never comes**

A freelance developer maintains usage dashboards for two unrelated clients, a ski resort and a print shop, each with its own Compliance API key. A config slip pairs the resort's key with the print shop's session IDs. His code looks for 403 to detect the mix-up and instead logs hundreds of "missing" sessions.

A session in an organization that the calling key cannot read is reported as a 404 of type `not_found_error`. Local sessions, which run on users' machines, give `Local session not found.`, and that includes IDs belonging to another parent organization. Remote sessions, which run in the cloud, give `Remote session not found.` Both messages also cover sessions that do not exist.

To spot the mismatch, he can call `GET /v1/compliance/apps/sessions/local` or `GET /v1/compliance/apps/sessions/remote` with the same key and compare the results with the IDs he queued.